**We're archiving workspaces we didn't create ourselves. The Claude Code one is on the list. Is it safe to archive?**

Not if anyone relies on Claude Code through Console billing. Archiving the Claude Code workspace disables Claude Code sign-in through Console billing, and the effect covers the whole organization, not only the person who archives it.

That workspace is absent from your own records because Anthropic creates it automatically, the first time a member signs in to Claude Code with their Claude Console account. It holds the per-user API keys that Claude Code mints at sign-in. Take it off your cleanup list unless you intend to turn off Console-billed Claude Code sign-in for everyone in the organization.